**Worked Example: Hillclimbing a Claude Prompt Against a Frozen Baseline**

A team has a Claude application that generates HTML pages and plans several rounds of prompt revision, a process called hillclimbing. Page quality is fuzzy, and the question is whether each new version beats the old one. The team therefore chooses pairwise blind comparison: a judge model reads the input and two candidate outputs and picks the better. With fuzzy criteria this tends to be more accurate than two separate absolute scores, because a judge answers "which of these is better" more dependably than it rates one output alone.

**Before round one.** The team runs the baseline once and writes its outputs to disk, one file per case, at `baseline/ref/<id>.html`. Every later variant produces fresh output that is judged against these files. The reference is never regenerated, since a new reference would silently change what "win rate" means from one round to the next.

**The baseline's own rows.** The baseline has nothing to beat, yet its rows still need the metric. The team writes the neutral value, `win = 0.5`, on each of them, because a report breaks when its primary metric is missing on the reference variant.

**Several rounds later.** One variant wins nearly 100% of its comparisons, and further edits no longer move the number. The metric has stopped discriminating. The team freezes that variant's outputs as a second reference and keeps the original in place. From then on every variant has two win-rate columns, one against the first baseline and one against the stronger reference.